`FileRetrieveResponse` is the object that the Claude Compliance API returns from GET `/v1/compliance/apps/chats/files/{claude_file_id}`. It holds metadata only and has nine fields: `id`, `claude_chat_ids`, `created_at`, `filename`, `md5`, `message_ids`, `mime_type`, `purview_sensitivity_labels` and `size_bytes`. Of these, `created_at` is the file's creation timestamp in date-time format, and `filename` is the file's display name, which is null if none is set.